People renting a tile saw or a floor sander from a tool hire company often ask its chatbot how to set the machine up. The company has manuals and how-to pages, but the bot, built on the Claude API, mentions them only now and then, and sometimes points to the wrong machine's manual.

The metric for this is citation provision relevance. It tracks two things about the links or sources that a Claude support chatbot offers: how often they appear and how relevant they are. The target is relevant sources in 80 percent of interactions where additional information could be beneficial.

That condition sets what gets counted. The developer first marks the conversations where more information would help, such as setup questions, and calculates the percentage over those alone. A link to the wrong manual does not count as relevant.